A bike-sharing operator lets an agent rework its station-balancing code, and the lead engineer wants the chance to sign off when a tool call stops for review. Managed Agents on Claude Platform covers this with a permission policy on the agent toolset. Under the `auto` policy, a call can pause for the developer's approval.

Check the dependency first: `auto` requires Go SDK 1.72.0 or later. The policy is set in the toolset's `DefaultConfig` when creating the agent with `client.Beta.Agents.New`, by pointing `OfAuto` at an empty struct.

```go
OfAgentToolset20260401: &anthropic.BetaManagedAgentsAgentToolset20260401Params{
    DefaultConfig: anthropic.BetaManagedAgentsAgentToolsetDefaultConfigParams{
        PermissionPolicy: anthropic.BetaManagedAgentsAgentToolsetDefaultConfigParamsPermissionPolicyUnion{
            OfAuto: &anthropic.BetaManagedAgentsAutoPolicyParam{},
        },
    },
},
```

The loop that streams the session's events answers each paused call. If nobody is watching the run, that loop should answer `deny`, and it should never answer `allow` to every pause.